Random IDs, UUIDs and timestamps take a new value on every Claude API request. Prompt caching is a prefix match on exact bytes, so such a value invalidates all cached content that follows it. Two treatments are available for these per-request inputs: eliminate them from the prompt, or move them to the very end, where no stable content comes after them.